At a large retailer, every AI request passes through a central gateway run by the platform team. Olumide, a new frontend hire, starts Claude Code against Amazon Bedrock's Mantle endpoint and gets a `400` that names the model ID he entered. He starts trying other IDs from memory, one after another.

That error means the model isn't served on Mantle, which has a lineup of its own apart from the standard Amazon Bedrock catalog; inference profile IDs such as `us.anthropic.claude-sonnet-4-6` don't work there. Because Olumide connects through a gateway, the fix is to ask the gateway's operator which model IDs to use and configure one of those.

The other remedies, choosing a Mantle-format ID that Mantle serves or running Mantle alongside the Invoke API, are for connections without a gateway.